**Create External Storage (Claude API, beta)**

Create External Storage is the Claude API method at `POST /v1/organizations/external_storage`. It registers a storage bucket that lives in the organization's own cloud account. The call does not verify the bucket: the new External Storage is saved with the status `pending_configuration`, and verification happens when the storage is activated. The endpoint is in beta and needs `efs-2026-10-01` in the `anthropic-beta` header.

```bash
curl https://api.anthropic.com/v1/organizations/external_storage \
    -H 'Content-Type: application/json' \
    -H 'anthropic-version: 2026-10-21' \
    -H 'anthropic-beta: efs-2026-10-01' \
    -H "Authorization: Bearer $ANTHROPIC_API_KEY" \
    -d '{
          "provider_config": {
            "account_id": "111122223333",
            "bucket_name": "acme-safety-retention",
            "region": "us-east-1",
            "type": "aws"
          }
        }'
```